A copy editor at a university press has sixty article IDs pasted in a column, one per line. She would like to process the whole column at once and also screen every paper for withdrawal notices, and she needs to know which steps can be done in bulk.

With Scholar Sidekick, an MCP plugin in the Claude marketplace, the answer depends on the tool. The resolve, format and export tools (`resolveIdentifier`, `formatCitation` and `exportCitation`) accept either a single identifier or a batch separated by commas or newlines. Her column already fits the newline-separated form.

The three checks work differently. `checkRetraction`, `checkOpenAccess` and `verifyCitation` are single-citation checks. Her sixty identifiers can be resolved, formatted and exported as a batch, but retraction screening proceeds one citation at a time.